**Fibery plugin tools for building content and structure**

The Fibery plugin for Claude, which connects Claude to a Fibery workspace, includes a group of tools for building workspace content and structure. Its Claude marketplace listing names these among them:

```
create_databases
create_entities
create_automation
create_custom_app
create_custom_app_dev_token
create_report
```

Going by their names, these tools cover databases, entities, automations, custom apps, a custom app dev token and reports.